**Refresh timing in the Zoom plugin's token-lifecycle guide**

The token-lifecycle guide in the partner-built Zoom plugin (anthropics/knowledge-work-plugins) tells developers to refresh a Zoom access token before it expires, and it recommends a 5-minute buffer. It warns against the reactive approach, in which the app keeps using the token until the Zoom API answers with a 401 error and only then refreshes. The advice applies to User OAuth and Device Flow, the Zoom flows that issue refresh tokens.

```javascript
// ✅ Refresh with buffer (5 minutes before expiry)
if (expiresIn < 300000) {
  await refreshToken();
}
```